The extraction schema in the prospect-intake skill of Anthropic's Claude for Financial Advisors plugin lists what is captured for each account in a prospect's files:

- Account type/registration (401(k), IRA, brokerage, etc.) and custodian/provider if shown
- Holdings: ticker/fund name, shares or units, current value, cost basis if present
- Fees visible on the statement
- Statement/export date
- Any restrictions noted, such as employer plan in-service withdrawal rules or vesting

Each `statement-extract` subagent works to it, and Claude follows it by hand if the subagent is unavailable.